A vineyard's harvest-planning agent reaches Claude Mythos 5.2 through a platform that is neither the Claude API nor Claude Models on Google Cloud (Anthropic managed). Its remote sensor server gains tools during the season, and conversations in progress then hit a 400.

The agent relies on the MCP connector, the beta feature that lets Claude call tools on a remote MCP server. Claude Opus 5.6, Claude Sonnet 5.6, Claude Fable 5.2 and Claude Mythos 5.2 count a change to the server's tools as a history edit. Beta `mcp-client-2026-09-15` pins the tool list, but only those two platforms offer it.

Everywhere else, the setting to use is `thinking.block_binding.prefix_mismatch_behavior: "drop_block"`, which drops the thinking blocks affected by the change. It requires beta `thinking-binding-controls-2026-08-01` and applies only where the platform offers that beta, so the developer confirms this first.